**Separate stop events, per-command timeouts and event names for Claude Code hooks**

Someone writing a Claude Code hook may want to set a time limit on one command or read the event's name from the input the hook receives. Both became possible on July 3, 2025, in version 1.0.41, a few days after version 1.0.38 (June 30, 2025) first released hooks. The timeout was optional and set per command, and the new input field was called `hook_event_name`. That release also divided what had been a single Stop trigger, producing the pair `Stop` and `SubagentStop`.